**Q: Any named customer results for Attention?**

Anthropic's case study on Attention, the Claude-powered platform of AI agents for sales operations, names two customers with specific results. Abridge, an AI healthcare company, saw a 5x improvement in coaching efficiency. Engine's go-to-market team was collectively saving over 250 hours per week, a total for the whole team and not a per-person number. The two figures measure different things: Abridge's concerns the efficiency of coaching, while Engine's is time saved. According to the case study, results like these depend on sales teams trusting the reasoning layer, which Claude provides, enough to use it in live deals.